**One-shot and multi-shot prompting**

One-shot prompting and multi-shot prompting are names for putting examples inside a prompt for Claude. Each example is a pair: a sample input and the output that Claude should give for it. A one-shot prompt contains a single pair, and a multi-shot prompt contains several. In a tweet classification prompt, for instance, one pair could match the input "Great game tonight!" with the output "Positive". The pairs guide Claude's response to the real input. Providing examples in this way is one of the most effective prompt engineering techniques.